A simple "hello" that gets a slow, costly answer from Claude Fable 5.2 reflects how the model works at `high` effort or above, where thinking precedes nearly every response. Telling the model to skip deliberation and respond directly might look like the fix, but Anthropic tested such an instruction and thinking continued at `medium` and higher. The control to change is the effort level, which should be lowered for those easy turns.